Dana runs a small online candle shop and sells through several channels. Late on a Monday she wants to know how the business is doing across all of them right now, and she would like to ask the way she would ask a colleague, in an ordinary sentence.

The Triple Whale plugin, listed in the Claude marketplace on claude.com, is meant for this. It connects Claude to Triple Whale, and its tagline reads "Analyze your real-time data across every channel". Once the two are connected, a user can ask questions about the business across every channel in plain language.

To start, Dana opens the plugin's page at https://claude.com/marketplace/plugins/triple-whale and selects "Add to Claude", which opens in a new tab. With Claude connected to her Triple Whale data, she can put her question in her own words.